The lead of a pediatric vaccination reminder service is writing a setup checklist for a colleague: where to turn on Anthropic's protections for patient data, who can do it, and how to roll it back.

The setting is HIPAA readiness, which eligible organizations can enable in the Claude Console:

1. Have an organization admin with the HIPAA management permission sign in.
2. Open the Data privacy page at `platform.claude.com/data-controls/privacy`. If the address opens a different page, the card is on that page.
3. Find the **HIPAA compliance** card. If it isn't visible and the page has a dropdown menu at the top, select **Organization**.

The checklist can't include a rollback step. Once HIPAA readiness is enabled for an organization, the configuration is permanent and an administrator can't disable it. This self-serve route isn't available to an organization with a zero data retention (ZDR) arrangement.